**Q: New to OAuth here. When someone clicks "Connect to Zoom" in my app, what actually happens, step by step?**

The Zoom plugin's authentication-flows guide, in Anthropic's knowledge-work-plugins repository, lays out Zoom User OAuth (the Authorization Code flow) as a sequence. After the click, the user is redirected to Zoom's authorize URL:

```
https://zoom.us/oauth/authorize?response_type=code&client_id=XXX&redirect_uri=YYY&state=ZZZ
```

The user grants permission there, and Zoom redirects back to your app's callback with `code` and `state` parameters attached:

```
https://yourapp.com/callback?code=AUTH_CODE&state=ZZZ
```

Your app then exchanges that code for tokens, uses the `access_token` for its Zoom API calls, and refreshes the token when it expires.